`--system-prompt` with `--system-prompt-file`, and `--append-system-prompt` with `--append-system-prompt-file`, are flag pairs that combine in Claude Code v2.1.283 and later. Before v2.1.283, each pair conflicted: passing both members in one invocation made `claude` exit with code 1 instead of starting the session, and the error message named the pair you had combined. The subagent pair, `--append-subagent-system-prompt` and `--append-subagent-system-prompt-file`, still conflicts.